Marta runs a small pottery studio that sells classes and handmade mugs online. Her site rarely turns up when people search for pottery lessons, and when a friend asked an AI assistant where to learn ceramics nearby, her studio was never mentioned. She already uses Claude and wonders whether she can work on both problems there.

Hermoso SEO & AI Search is a plugin listed in the Claude marketplace for this purpose. Its listing describes the goal as getting a website "found in search engines and named in AI answers, from Claude." That covers both of Marta's concerns: appearing in ordinary search results and being named when an AI assistant answers a question. The work happens from within Claude, and the listing names tasks such as auditing pages, researching keywords and writing blog posts. The listing is at claude.com/marketplace/plugins/hermoso-seo-ai-search.